Comparing today with yesterday produced too many false alarms in a travel agency's homemade Claude Enterprise spending monitor, so its developer wants a steadier signal. A week-over-week comparison can be computed from daily cost rows of the Usage and Cost Analytics API, requested for the trailing 2 weeks with `time_bucket_width="1d"` and `group_by=["actor"]`.

The script groups those rows by `group.actor.user_id`. For each agent it adds up the most recent 7 days, then the 7 days before them, and flags anyone whose recent week exceeds the prior week by a multiple the agency picks, for example three. Cost for recent days can still change, and the last day might be partial.

A flagged agent can be contacted, or their cap can be adjusted with `POST /v1/organizations/spend_limits` in the Spend Limits API, which is for Claude Enterprise organizations only and needs the `write:spend_limits` scope.